**Reading the Python in the Claude Cookbook's latency notebook, I see a `display` key on some thinking settings and not others. When does it get added?**

The latency optimization notebook adds `display` in exactly one case: when the thinking type is `"adaptive"`, its baseline. The Claude API then receives `thinking={"type": "adaptive", "display": "omitted"}`. The logic in its `Config` class is short:

```python
thinking = {"type": self.thinking}
if self.thinking == "adaptive":
    thinking["display"] = "omitted"
```

The notebook's two other thinking types go out with the `type` field alone. A Claude Haiku 5.5 run with thinking off sends `{"type": "disabled"}`, and a Claude Sonnet 5.5 run with the between-tools setting sends `{"type": "between_tools"}`, neither with `display`.